**Q: I pay for Claude Pro, so I assumed Anthropic's "consumer" terms were only for people who don't subscribe. Is that right?**

No. Claude Pro is a subscription to one of Anthropic's consumer services, and it falls under Anthropic's Consumer Terms of Service. When Anthropic revised those terms effective May 1, 2024, it named Claude Pro as its example of a consumer service subscription. That revision clarified how subscribers can pay for and manage a subscription they purchased via an app. If you have Claude Pro and want to know which terms apply to your subscription, the Consumer Terms of Service is the document to read.